A sales enablement lead spends her Fridays listening to a handful of recorded calls, aware that most conversations her reps have will never be heard by anyone who could coach them. She wants to know if any team has closed that gap completely. OpusClip, the AI video clipping company, did so with Claude Code, according to Anthropic's case study. Its sales call review coverage went from 5–10%, done by hand, to 100%, done automatically. The review produces something a coach can use: a structured coaching brief is generated for every conversation. Her situation resembles OpusClip's starting point, when so few calls were observed that the vast majority of rep performance went unreviewed.